**Q: Choosing between the Messages API and Managed Agents for a workflow with dozens of lookups per task. I'd like Claude to batch those lookups in a script and filter the results. Does that affect the choice?**

Yes. What you want is programmatic tool calling: Claude writes code that calls your tools from within a code execution container, so intermediate results get filtered before reaching its context window. Managed Agents doesn't offer this feature. It is available through the Messages API, on select models, on the Claude API, Claude Platform on AWS, Claude Models on Google Cloud (Anthropic managed), and Microsoft Foundry (hosted on Anthropic). If your design depends on programmatic tool calling, build it on the Messages API with the code execution tool at `code_execution_20260120` or later.